**Q: Beyond inference, I upload files and Skills and run batches on Claude Platform on AWS. Whose infrastructure holds all that?**

Anthropic uses AWS infrastructure to store your workspace content, such as prompts, outputs, files, Skills, and batches. It also uses AWS infrastructure to process your API requests and run model inference.

One exception depends on the workspace's creation time. For workspaces created before September 18, 2026, 00:00 UTC, Anthropic might process requests, store data, and run inference outside AWS. For older and newer workspaces alike, subservices might change without notice.

To pin inference to a specific geography, set the `inference_geo` parameter. It is set for each request.